A developer tuned the prompt for a Claude-powered math-tutoring app while the model was thinking at length. Later she dropped the effort level one notch to save money. Prompt and effort each looked fine when chosen, so she sees little reason to pay for another round of testing.

The extra round is insurance. Her winning prompt was selected at the earlier effort point, and the direct interaction between prompt and effort is unmeasured. A prompt tuned under rich thinking may not hold at lower effort.

Step 5 of an eval-driven cost-reduction search covers this gap with a joint confirm, a run that tests the full (model, prompt, effort) configuration together. She registers the quality band, cost margin and expected mechanism beforehand, re-samples effort around her chosen point at n>=3, and uses held-out cases if she has any. That result is the number she reports.